**Q: Our complaint has a count that the claude-for-legal element templates don't include. What am I supposed to do?**

That situation is expected, since the element template library of the claim-chart skill in Anthropic's claude-for-legal repository says it is not exhaustive. For a new cause of action or defense, it sets three steps:

1. Map the elements from the controlling pattern instruction, statute or Restatement.
2. If the template is likely to recur across matters, add it to the library with a citation.
3. Note the jurisdiction caveat: say where the elements vary, and give one representative alternative formulation.

Adding to the library is conditional, so step 2 applies only when you expect the claim or defense to come up again.